The pre-flight check in the QuickDesign skill's UGC video pipeline is a command the agent should run for non-trivial requests. It filters the QuickDesign CLI's list of video models for slugs containing `r2v` or `v2v`:

```bash
quickdesign video models | jq '.data[] | select(.slug | contains("r2v") or contains("v2v"))'
```

If the default model, `seedance-2.0-r2v`, is no longer listed, the agent picks the closest replacement. The rest of the pipeline still applies; only the syntax details in the model card need adjusting, or a new model card needs to be added.